**Glossary: terms in the `ant beta:sessions connect` terminal view**

The entries below describe the terminal view that the `ant` CLI opens with `ant beta:sessions connect <session-id>`, a beta command for an existing Claude Managed Agents session.

**Attach.** To connect a terminal to a session. The CLI loads the transcript, then follows new activity live. An attached user can send a message, interrupt the agent, or allow or deny a tool call that is waiting for approval.

**Detach.** To leave the view without affecting the session. Ctrl+C detaches, and so does Ctrl+D if the input line is empty. The session carries on, and the next connection reloads its full history.

**Following.** The state in which the view keeps up with live activity. PgUp and PgDn move through the transcript. Scrolling up suspends following, and End turns it back on.

**Interrupt.** To stop the agent while it is running. Esc does this by sending a `user.interrupt` event. Detaching is no substitute, since Ctrl+C leaves the agent working.

**Newline.** A line break inside a message being typed, entered with Alt+Enter or Ctrl+J.

**Primary thread.** The only thread of a multiagent session that the terminal view follows. It includes the messages that pass in both directions between the coordinator and its subagents. The browser viewer, started with `ant beta:sessions connect <session-id> --web`, follows all threads.

**Read-only.** The mode of the view when the session is `terminated` or archived. The transcript can be read, but the user cannot step in.

**Send.** What Enter does: the typed input goes to the session as a `user.message` event.